**`/workspace` and the two risks when sandboxes start**

`/workspace` data faces two separate risks once sandboxes start after a self-hosted Claude Managed Agents restore. First, sessions that you just archived again and sessions newer than the backup lose their files, so copy those files beforehand. Second, idle sessions can lose `/workspace` at the start unless retention is `0`. Set `CMA_SANDBOX_WORKSPACE_KEEP` in `.env`, or `dispatcher.retentionDays` in each sandbox values file, to `0` in the files of the release that you're starting, adding the line if it's absent.